**Q: How many Claude Code routines can I run per day, and do they eat into my normal usage?**

They do. Routines, the Claude Code automations that run on a schedule or trigger, draw down subscription usage limits in the same way as interactive sessions. On top of that, Anthropic's April 14, 2026 announcement gave daily limits by plan:

- Pro users can run up to 5 routines per day.
- Max users can run up to 15 routines per day.
- Team and Enterprise users can run up to 25 routines per day.

Both constraints apply, since the daily limits are in addition to the subscription usage limits. You can run extra routines beyond these limits with extra usage.